Writing a training handout for new support staff at a travel booking site, Hannah needs to list the ways an agent can direct a customer's attention on a shared screen. The site uses the Zoom Cobrowse SDK, where such markings are called annotations.

The Cobrowse SDK features reference in the partner-built Zoom plugin, part of Anthropic's knowledge-work-plugins repository, lists four annotation tools. Pointer highlights the cursor position. Draw allows freehand drawing. Highlight lays down a transparent highlight. Arrow points to elements on the page.

Her handout can match each tool to a task. An agent might circle a group of fare options with Draw, mark a line of text with Highlight, indicate the checkout button with Arrow, and use Pointer to show where the cursor is.